**Bringing Asana into a Claude Code plugin**

To call Asana tools from a plugin's commands, a developer first adds an Asana MCP (Model Context Protocol) server with OAuth, a step handled by the coverage of SSE servers in the mcp-integration skill. The same skill has a tool-usage reference for using those tools inside commands. Patterns for a plugin that combines commands and MCP come from the plugin-structure skill. Anthropic's plugin-dev plugin, the Plugin Development Toolkit for Claude Code, sets out this path in its README as the external-services use case.